Splitting tenants or trust levels into their own self-hosted Claude Managed Agents deployments is incomplete if the services behind them mix the deployments together. Where a secret manager is in use, the deployments' secrets must be kept apart in it. Where model calls pass through a model gateway, each deployment needs a distinguishing header value, with `x-tenant-id` as one possible header. The setting that holds this header is `inference.headers`.